**Where to change a proxy setting for an MCP tunnel**

To change a route or the logging level of the proxy in a Claude Platform MCP tunnel (a research preview feature), first check how the proxy was deployed. Helm users set values under `gateway.config.*`, and those values fill the rendered ConfigMap that the proxy loads. Compose users work with a YAML file instead, which the proxy expects at this path:

```
/etc/mcp-gateway/config.yaml
```